**What is Deephive? I saw the name in connection with Deepgram's customer support.**

Deephive is Deepgram's in-house multi-agent support system, built with Claude Code by an engineer named Jake. A central Opus-class agent reads the problem and spawns parallel, read-only Sonnet-class workers. Those workers pull context from Slack, DevRev, Notion, GitHub and Asana, then synthesize a diagnosis and draft internal handoffs and customer replies. Anything that gets sent or changed needs human approval.

Anthropic's case study says Deepgram supports its top accounts this way, and Anthropic is one of them. The reported pace is hours from root cause to pull request, and minutes to GPU-spec recommendations.